To let an agent analyze what makes a set of existing reports good, the reports first have to be somewhere the agent can read them. On Claude Managed Agents, a beta product of Claude Platform, that place is the sandbox. The developer uploads the documents and mounts them there, after which they can be read and processed. Managed Agents calls this upload-and-mount capability adding files.